**`message_start` and `message_stop` on a streamed thread**

The `message_start` event of a streamed response contains the response `id`, the value a message thread needs as `previous_message_id` for the next turn. Message threads are a Claude API beta (`message-threads-2026-08-12`) that store the conversation on the server, and they work with streaming. Having the `id` early does not make it usable early: wait for the `message_stop` event before you continue from it. A continue request sent before then can return a 404 error.